A Model Context Protocol (MCP) client built for version 2026-07-28 can end up talking to a server that implements an earlier protocol version. Results from that server lack the field identifying the result's type. For backward compatibility, the client MUST read such a result as though the value `"complete"` had been sent. The absent field in question is `resultType`, which newer 2026-07-28 servers MUST include.